A ski-resort concierge app already has a service that signs short-lived tokens with the company's own keys. Its developer wonders how Anthropic is supposed to know that those keys belong to the company, and drafts a message asking someone to add them by hand.

The route is Workload Identity Federation, a Claude Console feature. There, your organization registers its identity provider, the signing service in your infrastructure that publishes its public keys as a JSON Web Key Set (JWKS). The registration is what lets Anthropic accept JWTs signed with your keys. In Claude Platform OAuth, those JWTs are client assertions, which the back end sends to authenticate the app. `auth.claude.com` checks each one against the keys registered for its issuer and against the app's settings.

Claude Platform OAuth is a prerelease Beta Service that can change and might not be suitable for production use.